**Is there a Claude plugin for designing slide decks, and how much does it include?**

Yes. The Claude marketplace lists a plugin called Presentations & Slides Design - Automations.app. According to its listing, it offers 23 original presentation design skills. These skills aren't tied to a single slide program: the listing names PowerPoint and Google Slides and also says they apply to other decks. Each skill has its own name and handles one job. Two examples are presentation-brief, which shapes a rough request into a decision-ready brief, and pitch-deck-story, which works on investor pitch decks. The marketplace page for Presentations & Slides Design - Automations.app has an "Add to Claude" link.